**Twenty tokens in, 5,000 deducted**

Prompt length says little about how much allowance a request will use. In an illustrative loop from Anthropic, the opening call to the Claude API sends roughly 20 input tokens asking for a security audit. The response thinks through a plan and emits a `tool_use` block for `bash`, and those 5,000 generated tokens come off the countdown. Thinking and tool calls are part of what `task_budget` covers, along with tool results and text. The feature is advisory and in beta, enabled with `task-budgets-2026-03-13`.